Kofi, a computer science student on a Pro plan, opens claude.ai/code to get help with a class project and sees nothing but a GitHub login button. He isn't sure whether he has to click it.

To work in a GitHub repository in a Claude Code cloud session, he does need a GitHub connection. He can connect his GitHub account in the browser or, if he uses the GitHub CLI, run `/web-setup` from the Claude Code CLI in his terminal.

If Kofi prefers not to connect GitHub at all, Remote Control is the option that fits. With Remote Control, Claude Code runs on his own machine, and he monitors it from a browser or his phone.